Reviews with dates and ratings, whether pasted in or exported, rank as the best input for the review-reputation skill in Anthropic's Small Business plugin, and they are always available. Web research is always available too, covering whatever Google, Yelp and Facebook show publicly. For complaints phrased by customers themselves, the skill can add Zoho Desk as a support desk, and for praise and complaint wording in email threads it can add Gmail. Neither Zoho Desk nor Gmail is required.